**Isn't a closed SSE connection the signal that a Claude Managed Agents turn is done? That's how I've always treated streams.**

Not here. The stream from `client.beta.sessions.events.stream(session.id)` in the TypeScript SDK can fail partway through a turn, and it can also end with no error at all while the turn is unfinished. Completion is something you read from an event. Two statuses end the turn:

- `session.status_terminated`
- `session.status_idle` with a `stop_reason.type` other than `requires_action`

Until your client has seen one of those, reopen the stream, whether the previous one threw or closed quietly. An idle event with `requires_action` doesn't count, because it means the session is waiting on you. Also remember that a stream delivers only events that occur after it opens.